**Troubleshooting the MongoDB cookbook's self-hosted sandbox**

The self-hosted sandbox in `managed_agents/mongodb_on_cma/self_hosted_sandbox/` (anthropics/claude-cookbooks) runs a host poller, `ant beta:worker poll`, whose `--on-work` script starts one Docker container per Claude Managed Agents session. These checks apply when it is set up or adapted.

*The `bash` tool call never runs.* Look at whether the `--on-work` script starts the container detached. The poller posts a stop on the work item as soon as the script returns, and this cannot be turned off in the CLI. A `docker run -d` returns early, so the poller can stop the work before the container claims it. The script must stay blocked until the container exits.

*Skills are missing and no error appears.* Confirm that the environment key reaches the container as `ANTHROPIC_AUTH_TOKEN`. The skill-download client in the `ant` CLI resolves only `ANTHROPIC_API_KEY` or `ANTHROPIC_AUTH_TOKEN` and does not resolve `ANTHROPIC_ENVIRONMENT_KEY`. Without the extra variable, the download fails silently.

*Files from an earlier message are still present.* That is intended. The agent's working tree, `/workspace`, which also receives downloaded skills, is backed by a volume named `cma-ws-<session_id>`, so it survives across containers within one session. Use `docker volume rm` to discard it.

*The basic setup is in doubt.* The host needs Docker and an `ant` binary on its PATH that matches `ARG ANT_VERSION` in the `Dockerfile`. The README installs 1.10.0 from the anthropics/anthropic-cli GitHub releases. `ANTHROPIC_ENVIRONMENT_ID` (`env_...`) and `ANTHROPIC_ENVIRONMENT_KEY` (`sk-ant-oat...`) are exported before `./start.sh`. After a session pointing at that environment ID receives a message, the output should show these lines in order:

```
[start] polling env=env_... base=https://api.anthropic.com
[on-work] session=sesn_... work=work_... container=... (started)
```